**`cache_read_input_tokens` on a cache hit**

`cache_read_input_tokens` is the field of a Claude API response's `usage` object that counts tokens read from the prompt cache, the stored context that a request reuses. In the Claude Cookbook prompt caching tutorial (August 14, 2024), run with `claude-sonnet-4-5`, the call that hit the cache reported 187,347 cache read tokens, 16 regular input tokens and 8 output tokens. The cached Pride and Prejudice text was counted in this field and not in `input_tokens`. The Python code printed it like this:

```python
print(f"Cache read tokens: {getattr(cached_hit_response.usage, 'cache_read_input_tokens', 0)}")
```